Docker answers with `bind source path does not exist` when a developer at a podcast network tries to renew an expired server certificate. The network runs a Claude Enterprise MCP tunnel on Docker Compose so that Claude can search episode transcripts.

Two checks come ahead of renewal. First, that Docker message can mean that all of `data/` was lost. In that case, the data directory has to be created again before anything else. Second, if the tunnel's setup component issues the certificate and its last run failed, setup has to be run again.

With both settled, the developer renews on the first Docker Compose host, from the install's deployment directory. An added host doesn't renew, and an organization that issues its own certificate renews that certificate itself.